The AirOps plugin for Claude, listed in the Claude marketplace on claude.com, includes three prompt and analytics tools and three page tools. The prompt and analytics tools are `list_aeo_prompts`, `get_prompt_answers` and `query_analytics`. The page tools are `list_pages`, `get_page_details` and `get_page_prompts`. These six close the plugin's list of twelve tools, appearing in that order.